The `agent` key of `applyFlagSettings()`, the TypeScript Agent SDK method for changing settings mid-session in streaming input mode, switches the session's agent on the next turn. The switch brings along that agent's model override and hooks on the same turn, and normally its system prompt too. One exception concerns a session that reuses a recorded system prompt: there, the new agent's system prompt applies once the session is compacted.